**Q: If Claude walks me through setup with the `first-run` skill in Anthropic's computer-use-best-practices demo, it isn't supposed to look inside my `.env` file, is it? My API key is in there.**

Correct. The skill, found in the claude-quickstarts repository, gives Claude a firm instruction: "Never read the contents of `.env`." It rules out `cat`, `grep` without the `-q` flag, the `Read` tool, and any other way of displaying the file. The reason given is that the user's API key must never appear in the conversation or in Claude's context. Claude is told to check only that the key is present, never what its value is.